**Worked example: scanning a branch with the Claude Security plugin and committing the report**

A developer with uncommitted edits in the working tree wants a security review of a branch in Claude Code. Rather than open the Claude Security plugin's menu, she types the job after the command:

```
/claude-security scan my branch at high
```

Her request does not accept the cost in advance, so the scan asks once for confirmation of its time and token cost. Stages are reported as they start, and she runs `/workflows` for detail.

In the report directory she opens the revision stamp, `CLAUDE-SECURITY-REVISION-<sha12>.json`. If her uncommitted changes were part of the scanned tree, its filename carries `-dirty`. The stamp records the scanned commit, the effort, the severity counts and how thoroughly the run was verified.

For tooling she has `CLAUDE-SECURITY-RESULTS.jsonl`, with one JSON object per line, and `CLAUDE-SECURITY-RESULTS.sarif`, a SARIF 2.1.0 log suited to GitHub code scanning and IDE SARIF viewers. Both include `claudeSecurityPluginFindingId`, designed to remain stable between scans so that known and new findings can be told apart.

Suppose one finding is a hard-coded credential. The JSONL and SARIF identify it by file, line and symbol without quoting the line. An agent has also replaced credential values it found in the report, JSONL and SARIF with `[REDACTED]`. That step is a model's best effort rather than a guarantee, so she reads the files before sharing them. The scan would have said so had redaction failed or reported a file it could not clean.

The run's working files are already gone. The directory's own `.gitignore` keeps reports and suggested patches out of a stray `git add`, so to keep the report in history she deletes that one `.gitignore` and commits normally.